Past events are not delivered by a newly opened stream in Claude Managed Agents (beta); it carries only what happens afterwards. A C# client that posts its message and connects later won't see, on that stream, whatever happened in the gap. The fix is ordering: await the raw-response stream, post the `BetaManagedAgentsUserMessageEventParams`, and only then iterate with `await foreach`.

```csharp
var events = client.Beta.Sessions.Events;
using var stream = await events.WithRawResponse.StreamStreaming(session.ID);   // 1. open

BetaManagedAgentsEventParams message = new BetaManagedAgentsUserMessageEventParams
{
    Content = [new BetaManagedAgentsTextBlock { Text = "Add a unit test for the parser" }],
};
await events.Send(session.ID, new() { Events = [message] });                   // 2. send

await foreach (var e in stream.Enumerate()) { /* 3. read */ }
```